**Claude Code 2.1.32: Opus 4.6 and automatic memories**

Claude Code 2.1.32, dated February 5, 2026, listed two notable items among its changes. First, it made the Claude Opus 4.6 model available in Claude Code. Second, it changed how memories were handled, so that Claude automatically recorded them and recalled them as it worked in Claude Code.